# How to Load Skills from a Directory Listed in `.claude/settings.local.json`

Claude Code v2.1.349 or later can load skills, commands, and subagents from a directory that you list in your project's `.claude/settings.local.json`, which saves passing `--add-dir` at every launch. The listed directory must lie outside your other working directories.

**Check eligibility first.** This route is closed in two cases: the project isn't in a Git repository, or Git has ever tracked `.claude/settings.local.json`. In either case, pass the directory with the `--add-dir` flag instead.

**Find the right file.** Claude Code reads `.claude/settings.local.json` from the git repository root, even when you start it in a subdirectory. There are cases where it doesn't use the repository root, Windows being one.

**Steps**

1. Add the directory under `permissions.additionalDirectories`:

   ```json
   {
     "permissions": {
       "additionalDirectories": ["/home/dana/team-kit"]
     }
   }
   ```

   You can skip this if you already saved the directory in this project by choosing **Yes, and remember this directory** in `/add-dir`.
2. Start Claude Code inside the listed directory, here `/home/dana/team-kit`. Accept the trust dialog if it appears.
3. Start Claude Code in your project. If the trust dialog appears here, accept it and then restart Claude Code.

Both places need trust, the listed directory and the project itself, which is why Claude Code is started once in each of them.